The office is moving across town, and its network addresses will change. Priyanka, the network administrator, knows her company keeps a list of permitted addresses on its Anthropic organization. She wants her Rust migration script to fetch that list now and change it on moving day.

The list is the organization's IP allowlist. The Anthropic Rust SDK provides it in the beta namespace as `client.beta().organization().ip_allowlist()`.

```rust
// read_params: IpAllowlistRetrieveParams
client.beta().organization().ip_allowlist().retrieve(read_params)

// write_params: IpAllowlistUpdateParams
client.beta().organization().ip_allowlist().update(write_params)
```

`retrieve` sends `GET /v1/organizations/ip_allowlist`, and `update` sends `POST /v1/organizations/ip_allowlist`. Awaiting either call gives a `BetaIpAllowlist`. The path contains no identifier, and these two are the resource's only methods, so Priyanka makes her changes through `update`.